`VIDEO_SDK_SESSION_NAME` and `VIDEO_SDK_USER_NAME` are the two variables marked "Runtime" in the Android environment variables table of the Zoom plugin's video-sdk skill, a partner-built plugin in Anthropic's knowledge-work-plugins repository. The first, `VIDEO_SDK_SESSION_NAME`, is the session/topic id and is generated by the app's workflow. The second, `VIDEO_SDK_USER_NAME`, is the display name in the session and is generated from the app's user profile.